**Q: My understanding is that one C++ logging snippet covers the Zoom desktop SDKs on Windows, Mac and Linux. Is that right?**

Yes. The "SDK Logs & Troubleshooting" reference in the Zoom plugin for Claude, found in Anthropic's knowledge-work-plugins repository, groups Windows, macOS and Linux together as the desktop SDKs and shows a single C++ snippet for them:

```cpp
initParam.enableLogByDefault = true;
initParam.logFilePrefix = L"zoom_sdk";
```

The first line turns logging on, and the second sets the log file prefix to `zoom_sdk`. Watch the field name if you are coming from mobile: the desktop switch is `enableLogByDefault`, whereas the same reference uses `enableLog` for the Zoom iOS and Android SDKs.